The Commercial Terms of Service, the Service Specific Terms and the Internal use only terms are examples of what can make up a Claude customer's agreement with Anthropic. That agreement is the basis on which one of Anthropic's beta offerings is made available, including to companies that apply for it through a link from a software vendor. The offering is Enterprise Frontier Safeguards (EFS), and anyone planning to adopt it should keep in mind that it is still in beta.